**Q: About an hour into a long turn, my agent's dev server vanished and its `/tmp` cache was empty. What survives that? Self-hosted Claude Managed Agents on Kubernetes.**

Those symptoms match the 1-hour limit. On Kubernetes and Docker Compose, a sandbox stops after about 1 hour and the turn continues in a new one. The agent's work fares as follows:

* **Files in `/workspace`:** These are kept, including any that the interrupted tool call left.
* **Files in `/tmp`:** These are lost.
* **Unsaved changes to memory stores:** These are lost too.
* **Background commands:** These are not restarted.

A dev server started in the background falls in the last group, so it has to be started again. Files that the agent needs later in the turn belong in `/workspace`.